Owning fifty percent (50%) or more of an entity's outstanding shares is one of three alternative tests for linking legal entities into a single Contributor to Anthropic's k12-teacher-skills project. A second test is holding direct or indirect power to cause the entity's direction or management, by contract or otherwise. A third is beneficial ownership. Meeting any one of them amounts to "control" as section 1 of the project's Individual Contributor License Agreement v2.2 defines it.